**Using the Client authentication tab to install a replacement operator**

The **Client authentication** tab is where a Linked billing app (beta) receives a new operator service account, the account that bills customers, after the earlier one was archived. With customers already unlinked in the Claude Console, create another service account and its federation rule. It must be a member of the app's default workspace. Click **Change** under **Operator service account**, select it, and click **Change service account**. Authenticate the back end as it and wait a few minutes. Each customer then links again with their existing user profile, and the new connection ID and OAuth tokens replace the earlier ones.